**Q: First thing I see when the clinical-trial-protocol skill starts?**

A welcome message with a mode selection. The clinical-trial-protocol skill, from the anthropics/healthcare GitHub repository, generates clinical trial protocols for medical devices or drugs. When it is invoked, it tells Claude to display the welcome message first and then wait for you to choose one of three options:

- 1: Research Only
- 2: Full Protocol
- 3: Exit

Claude is told to execute according to the mode you select. Research Only runs Steps 0-1, which collect information on the device or drug and research similar protocols. Full Protocol runs Steps 0-5, through to a finished protocol file.